**Our team runs Claude Code through Amazon Bedrock in the terminal. Can we move to the Code tab in Claude Desktop and stay on Bedrock?**

You can, but not with Desktop's default connection, which goes to Anthropic's API. The route for your case is Claude Desktop on 3P (third-party providers). It runs the Code tab on Amazon Bedrock, Google Cloud's Agent Platform, Microsoft Foundry, or a self-hosted LLM gateway. Connecting the desktop app to a gateway for routing is also possible.

The Claude Code CLI, by comparison, supports three third-party providers: Amazon Bedrock, Google Cloud's Agent Platform, and Microsoft Foundry.